**The batch restriction on server-side fallback**

Server-side fallback, the Claude API beta that retries a refused request on another model, has no batch support. Its `fallbacks` parameter can't appear in any request of a batch. If it does, the API returns a 400 `invalid_request_error` for the batch as a whole:

```text
requests[{index}] (custom_id='{custom_id}'): The `fallbacks` parameter is not supported for batch requests.
```

The message carries the index and `custom_id` of a request that set the parameter. Requests without `fallbacks` are rejected along with it, because the rejection covers the entire batch.